The message `request completed` marks a finished request in the stack of a Claude Enterprise MCP tunnel, and the `mcp-proxy` service is what writes it. On a Docker Compose install, this command keeps only those lines:

```bash
docker compose logs --since 2m mcp-proxy | grep "request completed"
```

Because the command covers just the last 2 minutes of the log, run it within 2 minutes of the member's test tool call.